Whether an organization member's access to a connector is limited by role grants in the beta Claude organization API depends first on that member's organization role. If it is `managed`, a grant from any single role the member holds is enough to allow use of the connector, though the connector's `enabled` switch and `tool_policies` continue to apply. Members with a different organization role are not limited by these grants. The roles that carry the grants are the organization's RBAC Roles, where RBAC means role-based access control.